**Comparison: Four Partner-Built Artifacts in the Claude for Legal Gallery**

Anthropic partnered with legal tech companies and law firms to build artifacts, the interactive tools that teams use and share in Claude, for its Claude for Legal gallery. Four were described in the October 28, 2026 announcement.

| Artifact | Builder | Works on | Result |
|---|---|---|---|
| AI Governance Benchmark | Goodwin | A company's approach to AI governance | A benchmark that surfaces potential gaps |
| Harvey Intake | Harvey | Legal questions and requests from business users | Answers to routine ones; routing of the rest to a lawyer |
| Obligations Checker | Foley & Lardner | Agreements | A review of both parties' obligations |
| Subpoena Response Tool | PwC | A team's precedents, standard objections and templates | Automated, audit-ready first drafts |

Harvey Intake gives business users one place in Claude to send their questions. Routine answers come from Legal's own guidance in Harvey, and when a request goes to a lawyer, the reply comes back in Claude. Obligations Checker is meant for both sides of a closing: it helps validate expectations pre-closing and track them post-closing. The purpose given for Subpoena Response Tool is to let lawyers concentrate on complex issues while responding faster.

Anthropic said at the time that more artifacts were coming from Legora and Orrick.

PwC has a second role. Besides building Subpoena Response Tool, it is one of the implementation partners that organizations can work with when planning a rollout, alongside Accenture, AnswerRocket, Caylent, Deloitte, KPMG, Lazer, Perficient, phData, Protiviti, Provectus, Sia Partners, and Tenex. Organizations can also plan a rollout by talking to Anthropic's sales team.